Curious about what leaves the building when her connector process starts, a developer at a florist wholesaler is drawing the data flow between the stockroom server and Claude. She guesses that it sends only a credential.

The process is the tunnel client of a Claude Enterprise MCP tunnel, and on connecting it sends Anthropic a short set of details:

- the tunnel ID
- the names given to the routes, such as `docs`
- the versions of the tunnel client and the proxy
- the version of the chart, only for Helm deployments

A route is the path along which the proxy forwards a request to an MCP server, the server that offers tools to Claude. Whatever names the wholesaler picks for its routes will reach Anthropic. If it deploys with Docker Compose, the chart version stays off her diagram.